The `/plugin` command in Claude Code installs plugins from marketplaces. Plugins are extensions that bring custom slash commands, specialized agents, hooks and MCP servers to Anthropic's coding tool. The command is one of two routes described in the plugins README of the `anthropics/claude-code` repository; the other is to configure plugins in a project's `.claude/settings.json` file.

```
/plugin
```